**Q: Claude offered me two choices when I saved a website password. Is "Ask every time" stored any differently, or does it just prompt me more?**

The storage really is different. Saved logins, a beta rolling out gradually on Pro, Max, and Ultra plans in the US, let Claude sign in to websites for you in its browser. Every saved password is encrypted at rest with AES-256-GCM under a per-login key that Anthropic holds. "Ask every time" adds a second lock: the password is also encrypted with AES-256-GCM using a key that your passkey unlocks and that Anthropic doesn't hold. "Always allow" lacks that second layer. In either mode, Anthropic can see the site and your username, and in the cloud browser your password is entered in a browser running on Anthropic's servers.